More tokens and more time do not buy equal improvements at every effort level of Claude Fable 5.2. Past a certain point the gains become uneven and vary with the task, and most of the capability gain has already arrived. That point is `high`. Reaching it from `medium` improved results on most coding and knowledge-work evaluations tracked by Anthropic, though `medium` uses fewer tokens and less time and is the level to choose wherever your own evals hold.